One channel in a Slack workspace stores its own value for a setting, while the rest store nothing. When an administrator changes that setting on the workspace, the new value reaches the channels that store nothing, and the first channel continues with its own. The outcome is different for instructions, where the channel's are added on top of the workspace's. These rules govern workspace-level Claude Tag settings, which the Claude Tag API (beta, Claude Enterprise only) can update.